**Q: Cost estimates are on in our Claude Desktop on 3P setup, but the model we serve through our gateway under an internal alias doesn't count toward the number. What's missing?**

A rate for that alias. When `inferenceModelPricingEnabled` is on, Claude Desktop on 3P (third-party) shows an estimated USD cost on the Usage page, at Anthropic list price by default. Model IDs that cannot be matched to a Claude model, such as an opaque gateway alias, are left out of the estimate until `inferenceModelPricing` gives them a rate.

Add an entry to `inferenceModelPricing` with the alias as its `name`, plus the four required rates in USD per million tokens: `inputPerMtok`, `outputPerMtok`, `cacheReadPerMtok`, and `cacheWritePerMtok`. Both keys date from version 1.37937.0.